A museum's audio guide generates exhibit descriptions and passes them to a speech engine. Its Python code takes the first item in the response and assumes that it holds the description. Since the move to Claude Opus 5.6, that first item sometimes isn't the description, and the narration step breaks.

A Messages API response carries a list of content blocks, each with a type. Claude Opus 5.6 always has thinking on, and `thinking` blocks can come first, ahead of the `text` blocks. Code should therefore read the response by block type rather than by position:

```python
client = anthropic.Anthropic()

response = client.messages.create(
    model="claude-opus-5-6",
    max_tokens=4096,
    messages=[{"role": "user", "content": "Describe this bronze helmet for visitors: ..."}],
    output_config={"effort": "medium"},
)

for block in response.content:
    if block.type == "text":
        print(block.text)
```

The loop skips any `thinking` block and prints only the text. The 4096 output limit is low, so revisit it for real workloads.